**Welcome letter: what changes when you move from claude.ai to the Claude API**

Dear new teammate,

You mentioned that you have used claude.ai for very long chats. Before you start on our trip-planning assistant, here is one habit to unlearn.

A Claude model answers from its context window. Think of this as working memory, distinct from the data the model was trained on: it is whatever text the model can refer to while writing a response, and the response in progress is part of it.

Chat interfaces such as claude.ai can manage that window on a rolling "first in, first out" basis. The standard API behavior is different, because earlier turns accumulate in full. Picture a traveler's third message:

| Phase of turn 3 | Contents |
|---|---|
| Input | message 1, reply 1, message 2, reply 2, message 3 |
| Output | reply 3, which joins the input of turn 4 |

Every input phase holds the whole prior history plus the current user message, and nothing ages out on its own in this pattern. A traveler who revises an itinerary for an afternoon pushes the conversation steadily toward the context window limit, and a reply can be cut off when the limit is reached.

So we plan for growth from the start. For long-running conversations like ours, and for agentic workflows, server-side compaction is the primary strategy for context management on the Claude API. Please read up on it before you design the session logic, and do not assume that the rolling behavior of a chat interface applies to our requests.

Glad to have you here.